The Prioritized Action Plan from the `/seo-audit` skill in Anthropic's marketing plugin splits recommendations in two. Quick Wins, to do this week, take under 2 hours and have immediate impact, such as fixing title tags, adding meta descriptions, fixing broken links and adding alt text. Strategic Investments, to plan for this quarter, need more effort but drive long-term growth, such as building a topic cluster, creating a pillar page, launching a link-building campaign or overhauling site structure.